A small team making a podcast-transcription app is writing its onboarding guide. The designer's Mac gets all its tools from a package manager, while the backend developer prefers compiling things himself. Neither wants to pipe a downloaded script into a shell.

The Anthropic CLI, `ant`, which exposes Claude API resources as shell subcommands, has an install route for each of them. On macOS, Homebrew installs it from Anthropic's tap:

```sh
brew install anthropics/tap/ant
```

The backend developer can build from source, provided his Go toolchain is version 1.26.11 or later:

```sh
go install github.com/anthropics/anthropic-cli/v2/cmd/ant@latest
```

The guide should copy that module path exactly, including the `v2` segment, and list the Go version as a prerequisite for the source route.